# How to allow Code Mode in sandboxed Code sessions (Claude Desktop on 3P)

Code is the embedded Claude Code interface in Claude Desktop on third-party (3P). Code Mode is an experimental Claude Code feature in which Claude writes scripts that call its tools. It's off until a user turns it on in their own Claude Code `settings.json`. Users can do so where Claude Desktop connects directly to Amazon Bedrock, Amazon Bedrock Mantle, Google Cloud's Agent Platform, or Microsoft Foundry and isn't managed from the Enterprise Admin Console.

From Claude Desktop 19.39161.0 on, an administrator can let users turn on Code Mode in sessions that use the sandbox, the mechanism that applies folder and network limits to shell commands.

**Weigh the risk first.** The sandbox doesn't contain Claude's scripts. Should a web page or a file mislead Claude, a script can act with the user's full access and contact hosts that `allowedEgressHosts` doesn't list.

**Steps**

1. Confirm that the devices run Claude Desktop 19.39161.0 or later.
2. Set `codeModeWithSandboxEnabled` to `true` in Claude Desktop's configuration.
3. Check whether Claude Code managed settings on the device or on an SSH host also require the sandbox. In each file or profile that does, set `sandbox.allowCodeMode` to `true`.

**What these steps don't unlock**

Code Mode still stays off under `allowedWorkspaceFolders` and under limits on built-in tools. On a device configured by a bootstrap server or a managed source such as an MDM profile, those limits are a `disabledBuiltinTools` entry that removes a tool from Code sessions, or a `builtinToolPolicy` that sets a tool or a rule to `"ask"`.